# Postmortem: how a `timeout` setting hid a long Claude API request (Anthropic TypeScript SDK)

**What happened.** A report generator called `client.messages.create()` without streaming. When the team raised `max_tokens` to 30,000, every call failed immediately with an `AnthropicError`. An engineer added `timeout` to the client and the error stopped. Later, some requests from one office network ended with no response from Anthropic.

**Cause of the first failure.** The SDK predicts the duration of a non-streaming Messages request from `max_tokens`. Above 21,333, that prediction passes 10 minutes, so the SDK throws and the request never leaves the machine.

**Cause of the second failure.** Setting `timeout` to any value, on the client or on one request, switches that check off. It doesn't remove the risk behind the check: some networks might drop connections that sit idle, and a long non-streaming request can then fail or time out. A `timeout` is the option to take only when streaming and a smaller `max_tokens` are both impossible.

**Options considered.** Lowering `max_tokens` to 21,333 or less would satisfy the check, but the team wanted the larger limit. Streaming is the recommended fix. The generator needs only the finished message, so the team chose `client.messages.stream()` with `finalMessage()`. Code that handles events itself would pass `stream: true` instead.

```typescript
const stream = client.messages.stream({
  max_tokens: 30000,
  messages: [{ role: "user", content: "Write the quarterly report" }],
  model: "claude-opus-5-6"
});
const message = await stream.finalMessage();
```

**Follow-up.** The old code read response headers with `.asResponse()`, a method of the `APIPromise` that most SDK methods return. `client.messages.stream()` returns no `APIPromise`, so that call can't be used on it. The headers now come from calling `.withResponse()` on the stream.